**Distributing vetted hooks through an organization marketplace**

An organization can hand approved hooks to Claude Code users by placing them in a plugin in its own marketplace, force-enabling that plugin in the managed `enabledPlugins` setting, and setting `allowManagedHooksOnly` to `true` in managed settings. Sharing a name with the approved plugin does not get another plugin through, because the check uses the whole `plugin@marketplace` ID, and a different marketplace means a different ID. Force-enabling is not enough for a mod (plugin code that registers hooks): it must also count as the organization's before Claude Code loads it.